fal Agent, a creative agent powered by Claude and built on the fal generative media platform, lets users reference assets that they already have. Those can be existing images, videos and other assets from the user's library. fal's Claude Marketplace listing calls the capability "Organize and reuse assets" and gives its purpose as maintaining consistency across projects.